Tokens still get checked on a Claude Enterprise MCP tunnel even when every certificate has to stay untouched. That hold arises if a running proxy might serve a certificate authority (CA) with no recorded fingerprint and an additional-CA case, such as a failed replacement, applies. The Owner then leaves all certificates on the tunnel unrevoked and gets in touch with the Anthropic account team. This handling is the unrecorded-CA exception, set out in the step "Allow for a CA that you have no record of."